How many batch requests may an organization have enqueued, and what limits govern its use of the web search tool? Both answers come from the same call that reports Claude model limits. Each of these areas is a rate limit group with its own entry, and all of them apply across the organization as a whole. The call doesn't answer the same question for other products such as Claude Managed Agents. The endpoint is `/v1/organizations/rate_limits` in the Rate Limits API, part of the Claude Admin API.